Screenwriters using a script-doctor app load a full screenplay as a cached system prompt. The developer has already written custom code that decides which refusals deserve a second attempt on another model, and writers complain when a half-finished scene note restarts from scratch.

All three of the cases that fallback credit is meant for appear here: a hand-written retry after a refusal, long cached conversations or system prompts, and a wish for the second model to carry on with a partial answer. Fallback credit is a Messages API beta (`fallback-credit-2026-07-01`, sent on both requests). The app reads the token from `stop_details.fallback_credit_token` and sends it as `fallback_credit_token` on the retry, within 5 minutes. When `fallback_has_prefill_claim` is `true`, appending the refused content as a final assistant message lets the fallback model finish the note.